A developer adding desktop automation to a hotel booking back office reuses a reply builder from an older custom tool. It emits a type, an ID and content, and she wonders whether Claude's mouse and keyboard calls need anything more.

They need one more field. Every `tool_result` for a member of the Claude API's computer use toolset (`computer_toolset_20260801`) includes `"toolset_name": "computer"`, on error results as well as successful ones. In Python, where `block` is Claude's `tool_use` block and `output` is what her handler returned:

```python
result = {
    "type": "tool_result",
    "tool_use_id": block.id,
    "toolset_name": "computer",
    "content": output,
}
```

The `content` takes either of two forms. It can be a string, such as `"clicked at (500, 400)"`, or a list of content blocks, such as a screenshot image. Setting `toolset_name` when the dictionary is first created means that failures, which add `"is_error": True`, carry it too.